Two people at a museum foundation quote different Claude totals for the same exhibition budget. The curator says $250 USD; the developer's grant-reporting page says $200 USD and shows another $50 USD with no label at all. The exhibition has a claude.ai project tagged `cost_code` = `CC-4410` that cost $200 USD, and the curator put the same tag on a $50 USD chat outside that project.

The gap comes from the kind of Usage and Cost Analytics API report. A report by project tag counts project tags only, so it gives `CC-4410` $200 USD and lists the chat's cost with no value. A report with chat and session tags adds the chat to the tag's total and gives $250 USD.

To match the curator, the developer groups by `tags.claude_apps[cost_code]`. That report is in beta for eligible Claude Enterprise organizations.